A gym chain's developer reuses the paging helper that she wrote for her membership system. It appends `per_page` to every list call, which other services ignored without complaint. Her plugin inventory request is rejected outright.

The Plugins API for Claude Enterprise organizations returns `400` for a query parameter that the endpoint does not recognize. Its paging parameters are `limit` for page size and `page` for the cursor:

```http
# Rejected
GET /v1/organizations/plugins?per_page=50

# Accepted
GET /v1/organizations/plugins?limit=50
```

A `400` has other meanings too. It covers invalid input, and an operation that does not apply to the given plugin or marketplace. When one appears, she should read the error's `message` and check that no shared helper or proxy is adding parameters. The request has to be corrected before it is resent.